Teams that run computer use with Claude Sonnet 5.5 or Claude Opus 5.5 through Amazon Bedrock have tool work to do before adopting Claude Opus 5.6. Their current model accepts the `computer_20251124` tool there, but Claude Opus 5.6 refuses it with a 400 error. The earlier version's beta header has to be dropped and the agent loop has to be updated. In place of the old tool, the request declares the `computer_toolset_20260801` toolset.